On his first week at a new job, Kwame, a junior front-end developer, is given access to the team's test results. He is unsure whether his token is accepted, what he is allowed to see, and which features each project offers.

TestDino's `health` tool answers these questions. The testdino-health skill, part of the TestDino plugin in the anthropics/claude-plugins-community GitHub repository, lists five things that `health` confirms:

- PAT (personal access token) validation status
- connection status
- organization access
- project access
- available modules for each project

The first two items show Kwame whether his token works and whether TestDino is connected. The next two show the organizations and projects open to him, and the last shows the modules available in each project. The skill tells Claude to use `health` first when a user wants to check the connection, list organizations or projects, or validate a PAT.